A benchmark score can be higher, and its cost different, because a model encountered the tasks while it was being trained. The size of that shift may vary by model and by setting. Anthropic flags this possibility for its Claude Platform cost and intelligence measurements, because many of the benchmarks used there are publicly available and their tasks might have appeared in training data.